**Error: a Claude Code skill requires bash but Git Bash was not found**

```text
Skill <name> requires bash (`shell: bash` in frontmatter) but Git Bash was not found
```

Claude Code displays this error when a skill is invoked on a system with no bash, which is the situation on Windows when Git Bash is absent. None of the skill's injected shell commands execute, because the failure comes first. Every other combination of frontmatter and environment sends the commands to the Bash tool or the PowerShell tool. The one that fails is a missing bash paired with the frontmatter line `shell: bash`.